Dmitri wrote a small Python tool server that takes a `--port` flag. He typed the launch command straight after the server name in `claude mcp add`, and Claude Code tried to parse `--port` as one of its own options.

His command lacks the double dash. For a stdio server, meaning a Model Context Protocol (MCP) server that runs as a local process, `--` marks where Claude Code's own options end. Options such as `--transport`, `--env` and `--scope` go before it. The command and arguments that run the server go after it, and they are passed to the server untouched.

```bash
claude mcp add --env KEY=value --transport stdio myserver -- python server.py --port 8080
```

Written this way, Claude Code runs `python server.py --port 8080` with `KEY=value` in the environment.